# How to set up the home for end-customer traffic under Enterprise Frontier Safeguards

Use these steps when your company offers Enterprise Frontier Safeguards (EFS) to its own customers, called end customers. Each offering is classified as promptable or non-promptable, and most EFS requirements depend on that classification. The rule on where the traffic lives applies to both kinds.

**1. Confirm that EFS is what you are offering.** These requirements belong to EFS. If your goal is zero data retention (ZDR), begin elsewhere, by checking which end customers are eligible.

**2. Pick the container that matches your platform.**

| Platform | Serve end customers from |
|---|---|
| Claude Models on Google Cloud (Google managed) | A separate project |
| Amazon Bedrock | A separate account |
| Other cases | An external organization |

**3. Keep internal use out of it.** The external organization serves all of your end customers and must stay apart from the organization that your own staff use. On the two platforms named above, the separate project or account takes the place of the external organization.

**4. Don't split the container by offering type unless you want to.** A promptable offering and a non-promptable offering can run in the same external organization. They can likewise share the Google Cloud project or the Amazon Bedrock account.

**5. Pause before creating user profiles on a cloud platform.** A user profile's ID is what you send on each request to attribute it. If the offering is non-promptable and runs on a cloud platform, ask your account team which requirements apply, and do so before you create any profile. Claude Platform on AWS counts as a cloud platform for this purpose.